An escape-room chain is relocating its game-masters' chat to another Slack channel where Claude already works with hand-tuned instructions. The developer plans to swap the IDs in Terraform and treats it as a rename.

For Claude Tag's `anthropic_beta_claude_tag_slack_channel` resource, editing `slack` is a replacement, and it touches both channels. The old one is removed from Claude Tag, sessions and memory included, with no way back. The destination is already set up, so the apply acts like any first apply: it clears whichever of `enabled`, `instructions`, `model`, `environment_id` and `guest_policy` the configuration omits, and the stored values can't be recovered.

Declare the settings worth keeping before applying. The plan also fails until `deletion_protection = false` has been applied separately. The Claude Tag API is in beta for Claude Enterprise organizations only.